Illustrations owned by a small publisher have turned up on a website that hosts user uploads, and the publisher's lawyer asks what route exists to get them removed. After she runs the infringement-triage skill from the ip-legal plugin in Anthropic's claude-for-legal repository, Claude may offer a DMCA takedown with these words:

> Want me to prepare a DMCA takedown? Run `/ip-legal:takedown`.

The skill sets four conditions for that offer. The triage has to point toward an assertion, the posture recorded in the team's practice profile has to support asserting, the triage mode has to be copyright, and the accused material has to be hosted content. Her facts supply the last two. The triage itself does not draft the takedown, because `/ip-legal:takedown` is a separate skill gated by the approval chain in the practice profile.